**In my C# client an `agent.mcp_tool_use` event came in with `EvaluatedPermission` set to `ask`. What is it asking for?**

The session wants your decision on whether that call may proceed. In Claude Managed Agents (beta) sessions with async tools, where the agent can keep working while calls are open, three event types can carry `ask`: `agent.tool_use`, `agent.mcp_tool_use` and `agent.custom_tool_use`. The field is `evaluated_permission` in the API, `EvaluatedPermission` in C# and Go, and `evaluatedPermission` in Java and PHP. For any of the three, review the call, continue reading the event stream while you do so, and reply with a `user.tool_confirmation` event that holds your decision. The pending call doesn't halt the agent's other work during your review.